**Recipe: promote an added host, then retire the original**

*Applies to:* a Claude Enterprise MCP tunnel on Docker Compose where the first host (the one set up first) is leaving and at least one added host that uses its certificate is staying. In any other removal, skip the promotion part.

**Before you begin.** Record CA (certificate authority) fingerprints. An added host relies on its first host's CA, so its entry lists each fingerprint of that first host.

**Promote the added host.**

1. Copy everything in the first host's `data/` directory to the added host, leaving out `connect-token`. Preserve owner and mode.
2. Delete any transfer copy. Your backup of `data/` stays.
3. Move the daily renewal to the promoted host.
4. Create both containers again there.

Test a remaining install with a tool call before going further.

**Stop the original host.** In its deployment directory, stop the tunnel client and remove the containers:

```bash
docker compose stop tunnel-client && docker compose down
```

Take any daily renewal of this install out of that host's schedule. Then run `docker compose ls -a`. Each other project listed from this directory needs the same command with its project name given twice:

```bash
docker compose -p <name> stop tunnel-client && docker compose -p <name> down
```

**Clear the original host.** Once an Owner has handled the token revocations, and any CA that nothing else uses, confirm that the moved CA is present on the new first host. Only then delete the old `data/`:

```bash
sudo rm -r /path/to/mcp-tunnel/data
```

Spell out the full path, which protects other directories named `data`.